**Support ticket: a 400 error after moving Claude progress updates to Amazon Bedrock (bedrock-runtime)**

**Customer:** Our agent runs on Claude Sonnet 5.5 and shows progress updates, the notes Claude writes between tool calls. It worked on the Claude API. On bedrock-runtime, every request with thinking `display: "updates"` fails with a 400 `invalid_request_error`. Is the feature missing there?

**Engineer:** It is available. Progress updates are in beta on Amazon Bedrock (bedrock-runtime), and also on Amazon Bedrock, the Claude API, Claude Platform on AWS, Microsoft Foundry, and Claude Models on Google Cloud (both Anthropic managed and Google managed). The feature is eligible for zero data retention (ZDR), with restrictions for Covered Models.

Your request most likely lacks the beta. When `thinking-display-updates-2026-08-18` is absent, `"updates"` gets the very error that an unrecognized value would get. On bedrock-runtime the beta is sent in the request body:

```json
{
  "anthropic_beta": ["thinking-display-updates-2026-08-18"]
}
```

Merge that field into your existing body. Once the beta and `display: "updates"` are both present, each `thinking` block that carries text is a progress update.

**Customer:** That fixed it. Can we get update text without sending a beta at all?

**Engineer:** On Claude Sonnet 5.5 you can, by setting the thinking `type` to `"between_tools"`. No beta is needed, and the same rule holds: a `thinking` block with text is an update. Responses under that setting contain no reasoning blocks. The option belongs to Claude Sonnet 5.5, so an agent that moves to Claude Opus 5.6 would need `display: "updates"` plus the beta again.

**Status:** Resolved.